**Home packages of Claude API error types in four SDKs**

`com.anthropic.errors` (Java package), `Anthropic\Core\Exceptions` (PHP namespace) and `Anthropic::Errors` (Ruby module) hold the Claude API SDKs' status and connection error classes. Rust's `CallError` and `StreamError` sit at the root of the `anthropic` crate. Types tied to an error code, the value in `error.details.error_code`, live somewhere else: `com.anthropic.models.EnforcedSpendLimitReachedException`, `Anthropic\EnforcedSpendLimitReachedException`, `Anthropic::EnforcedSpendLimitReachedError`, and `ErrorCode` in `anthropic::error`.

```rust
use anthropic::{CallError, StreamError};
use anthropic::error::ErrorCode;
```